**Build the recovery code on day one**

Discarding messages after sending them is unsafe even when the Claude Messages API is holding the conversation. A reply can arrive and still go unstored, for example when a fallback model produced it or when `max_tokens` truncated its closing tool call, and nothing in the response flags this. The only way back is to resend the entire history, which requires a local record of both the user's messages and Claude's. In message threads (beta), that resend is called a replay, and the application remains the source of truth.